The team behind a recipe-planning chat app wraps every call to its Claude Managed Agents session in hand-written timers, then tries to match those logs to what happened on the server.

OpenTelemetry tracing records these calls as spans, meaning single steps in a trace. The Anthropic SDK's session tool runner lists and streams the session's events, and those requests show up as `anthropic.sessions.events.list` and `anthropic.sessions.events.stream`. A call to `sessions.events.send`, whether it carries a user message or a tool result, shows up as `anthropic.sessions.events.send`.

The matching comes from setting up both SDK tracing and API tracing. Each request then has a CLIENT span from the SDK, and its child is a SERVER span of the same name from the Claude API. The team can open one trace and see both sides of each request together.